A learning coordinator at a logistics company is asked each month which employees have finished their training on Claude, and she wants her company's software to answer instead of her. The Admin API, the interface through which an organization's own software reads administrative data, now covers this. Anthropic announced in the Claude changelog that the Admin API returns Claude Academy enrollments. Eligible Claude Enterprise organizations can read their members' enrollments, the status of each one, and completion dates.

Two limits shape what she will see. The records cover current members of the organization, and they cover only courses that count toward the organization. If her company is an eligible Enterprise organization, its systems can fetch the records from the read-only endpoint `GET /v1/organizations/academy/enrollments`.